**Code review: status bar for a TypeScript Agent SDK app**

The submitted handler writes one status line per message:

```typescript
import { query } from "@anthropic-ai/claude-agent-sdk";

let active = 0;
for await (const m of query({ prompt: "Run the tests" })) {
  if (m.type === "system" && m.subtype === "task_started") active++;
  if (m.type === "tool_progress" && m.heartbeat)
    console.log(`Tool ${m.tool_name} running`);
  if (m.type === "tool_progress" && m.subagent_retry)
    console.log(m.subagent_retry.error_category);
  if (m.type === "auth_status") console.log("Signing in");
}
```

**Counter.** Every task is counted as activity. Skip those with `ambient: true` (Agent SDK v0.3.247 or later), which are not part of the session's work. They include Claude Code's own operational tasks and live-update watchers, even ones the user asked for.

**Heartbeat label.** Not every heartbeat, the liveness frame marked `heartbeat: true`, describes a tool. On Agent SDK v0.3.323 or later, a `tool_use_id` with the prefix `hook-` means a long-running hook, and `tool_name` is an event name such as `PreToolUse`. The current code would print "Tool PreToolUse running". Branch on the prefix:

```typescript
const kind = m.tool_use_id.startsWith("hook-") ? "Hook" : "Tool";
```

**Retry text.** `error_category` (part of `subagent_retry`, Agent SDK v0.3.214 or later) is printed raw, yet it is a token meant for selecting your own wording. Map `rate_limit`, `overloaded`, `authentication_failed`, `server_error`, `cloud_credential_error` and `unknown` to sentences. Route unrecognized values to the `unknown` wording, since future releases can extend the list.

**Authentication line.** `SDKAuthStatusMessage` is emitted during authentication flows, but the handler ignores its contents. Show "Signing in" only while the boolean `isAuthenticating` is `true`, and surface the optional `error` string when present. `output` is an array of strings, so join it before display.